**Q: Duplicate events after rejoining a Claude Managed Agents session (Ruby). What do I key on?**

A: Use each event's `id`. Build a `Set` of IDs from the listed history, then open every live iteration with two lines: skip the event if its ID is known, and otherwise record it.

```ruby
require "set"

stream = client.beta.sessions.events.stream_events(session.id)

seen_event_ids = Set.new
client.beta.sessions.events.list(session.id).auto_paging_each { |past| seen_event_ids << past.id }

stream.each do |event|
  next if seen_event_ids.include?(event.id)
  seen_event_ids << event.id
  # process new events here
end
```

The stream is opened before the listing so that it buffers new events in the meantime, and the set filters out those that the history already returned. One caution: skipping by ID also skips paused tool calls from the history, so separately answer any `ask` there that has no confirmation and no result.